Cleaned data, statistical analysis, charts and a written explanation of what matters are what a user can get back after handing raw data to Claude. Anthropic presented this on September 9, 2025 as one of several example uses and described the results as polished outputs. The work is done through file creation, the feature that lets Claude create and edit spreadsheets, documents, slide decks and PDFs in Claude.ai and the desktop app.